**Q: Our general counsel raises the same questions at every single launch. Can the Product Counsel plugin build those in so I stop getting caught out?**

It is designed to. The `cold-start-interview` skill of the product-legal plugin, in Anthropic's anthropics/claude-for-legal repository, has a group of questions headed "What keeps you up at night?" One asks what your GC (general counsel) asks about in every launch review, and the questions the GC always asks become mandatory checks on every `/launch-review` memo. The other asks for the worst case that is actually realistic if a launch goes wrong. "Someone sues us" is not the answer it wants: it asks who would sue, for what, and whether it would stick.